Which customer-side sample to study depends on the feature you want to see. Timed holds, waitlists, transfers, a venue map, and all-in fee disclosures are in entertainment. A plan matrix, account context, and server-authored fee disclosures are in telecom. An itinerary component and date-bound inventory are in travel, while retail shows the built-in components handling memory, checkout, cart, plans, comparison, and search. These four storefronts, each backed by fictional data, come with the open-source Claude for commerce blueprint.